# Decision guide: can Claude for M365 collector data answer your question?

Claude Enterprise organizations and direct-provider deployments on Amazon Bedrock, Google Cloud Vertex AI, Microsoft Foundry, or an LLM gateway can send telemetry from the Claude add-ins for Excel, PowerPoint, Word, and Outlook to their own OpenTelemetry collector. If an administrator-managed settings document delivers the collector, tool inputs require their content category, and tool outputs require theirs plus traces turned on.

| Question | Answer | Reason |
| - | - | - |
| Did a web search succeed? | Yes | Its output holds the result count and the API's error code or `ok`. |
| What did the results or the fetched page say? | No | Neither web tool's output holds results or page text. |
| How large was a fetched page? | Yes | Web fetch output holds the code, the host, and the data length in characters (base64 text for a PDF). |
| What code did Claude run, and what did it print? | Yes, up to the attribute size cap | The code execution tool's input is the code, and its output is the printed text. |
| Which address did that code fetch? | Possibly | It can appear in either, and the fetch can have its own tool span. |
| How many tool calls failed, judged by diagnostic log records? | No | Declined changes, policy-blocked tools, and PowerPoint slide worker failures send no `tool_execution_failed` record. Some policy refusals send their own record. |
| How many `execute_office_js` scripts threw or had a call rejected by Office? | Not exactly | About one in a hundred sends a diagnostic record. |
| How many scripts timed out or were refused by the add-in? | Yes | The add-in sends a record each time. |

Diagnostic log records are the ones the add-in sends when it logs a warning or an error. Web fetch runs only with a Claude account sign-in.